**Third-party platform terms of service and Claude**

A third-party platform's terms of service govern a person's use of Claude whenever that person accesses Claude via the platform or service provider. Anthropic flags this as an important note alongside its explanation that the Data Processing Addendum (DPA) is automatically incorporated into its Commercial Terms of Service. The rule applies to those cases of third-party access, so it is the route to Claude that determines whether the platform's terms are the governing ones.